A voice-driven cooking coach talks users through recipes in real time. Whenever the history gets long, the developer's prototype goes quiet while a summary is written, and the cook is left waiting over a hot pan.

Compaction on demand, a Claude API beta that uses the `compact-2026-09-04` header and the top-level `compaction` parameter, can run in the background. The request for Claude's server-written summary runs while the coaching continues, and the app swaps the returned block in when it arrives. The block goes first in `messages`, in place of the messages it summarizes.

Background compaction can be combined with the option that keeps recent turns, so the latest cooking steps stay word for word while older ones are summarized.

Compaction at a token threshold, also in beta, can't run in the background. It runs inside the request that reaches the threshold.